A comparison of workflows with agents, three workflow types (parallelization, chaining and routing), and lessons on agents and tools and on environment inspection are taught just before the final assessment of Claude Academy's course "Claude with Google Cloud's Vertex AI". A 5-minute quiz, the eighth of the course's nine, follows the Workflows vs agents lesson. The module containing all of this is "Agents and workflows".